**What `--add-dir` and `/add-dir` load**

The `--add-dir` flag and the `/add-dir` command add a directory to a Claude Code session and load that directory's skills along with granting file access. They treat instruction files differently: the added directory's CLAUDE.md and `.claude/rules/` files load only when the `CLAUDE_CODE_ADDITIONAL_DIRECTORIES_CLAUDE_MD` environment variable is set. Without that variable, a launch such as `claude --add-dir ../shared` brings in the skills from `../shared` and leaves its CLAUDE.md and rules out.